**Q: I inherited an older C# codebase that uses Haiku 3, Sonnet 4 and Opus 4.1. I figured only Haiku 3 was deprecated. True?**

No, all three were deprecated in the Anthropic C# SDK, each in a different release. Version 12.8.0 (2026-02-19) deprecated `haiku-3`. Version 12.15.0 (2026-04-14) marked Sonnet 4 and Opus 4 as deprecated. Version 12.26.0 (2026-06-05) marked Claude Opus 4.1 as deprecated.

Opus 4 and Opus 4.1 are separate entries: the April release covered Opus 4, and Claude Opus 4.1 followed in June. If your codebase pins an SDK version older than 12.15.0, that version predates the Sonnet 4, Opus 4 and Opus 4.1 markings, which may be why you only knew about Haiku 3.